**Q: I'm switching to Claude from another AI assistant, and I heard there's an import tool. Does it bring over all my old chats?**

No. At this time, it isn't possible to import conversation history from another AI provider into Claude, so your old chats won't transfer. The tool you probably heard about is the memory import feature, which moves something different: it transfers memory from other AI providers into Claude. Memory import is available to Free, Pro, Max, and Ultra users, so the free Claude plan includes it. For details, read the Claude Help Center article "Import and export your memory from Claude."